An industry analyst tracking AI coding tools wants to know whether companies are using them more, and what is behind any growth. Asked in a Q&A with Anthropic about accelerating enterprise usage of Devin, Cognition's AI software engineer, co-founder and CPO Walden Yan offered an estimate: "I think our usage of Devin since late last year is up at least 7x." The period is counted back from the time of that interview. Yan named two partial causes. One is new use cases such as debugging and security scanning. The other is greater long-horizon consistency, meaning steadier work over long tasks, which lets people run these agents for longer and trust them. The analyst should record the 7x figure as Yan's estimate.